The Zoom Meeting SDK is the client-side event pattern in the guide "Retrieve Meeting Details and Subscribe to Events", part of the partner-built Zoom plugin for Claude. The guide rates it very low in latency, meeting-specific in scope and low in setup complexity, and calls it best for in-meeting UI and participant views. For a custom meeting UI the skill chain is `zoom-rest-api` → `zoom-meeting-sdk`, with three steps: get the details, join the meeting, then listen to SDK events.